Four default statuses in the Canopy app map onto only three categories, because an issue marked In Review is counted as In Progress. The remaining statuses, To Do, In Progress and Done, match their like-named categories. Those categories mean work not yet started (To Do), work being actively done (In Progress) and finished work (Done). This mapping is given in the workflow states of the Canopy build plan, which is held in Anthropic's archived riv2025-long-horizon-coding-agent-demo repository.